Rafael builds furniture and asks Claude Free to help with cut lists. When an answer gets a measurement wrong, he wants to tell Anthropic, and he is curious how long such a report stays on file once it's sent.

He can give feedback with the thumbs up/down button, and sending a bug report also counts as feedback. For users of Claude's consumer plans (Free, Pro and Max), Anthropic retains the data associated with a feedback submission for 5 years. If Rafael presses thumbs down on the faulty cut list and submits it, the data associated with that submission is kept for that period.

A positive rating is treated the same way, since the 5 years cover feedback through either thumb as well as bug reports. Commercial products such as Claude for Work and the Anthropic API are covered by a separate retention article.